**Upgrade walkthrough: adding thinking to a Python script that streams Claude text**

Suppose a script built on the Anthropic Python SDK calls `client.messages.stream()` and prints each piece of `stream.text_stream`. That loop suits plain answers. It also appears in tool requests, because the same method takes `tools` and `tool_choice` next to `model`, `max_tokens` and `messages`. A weather request with `model="claude-opus-5"`, `max_tokens=1024` and `tool_choice={"type": "any"}`, for instance, reads its prose from `text_stream`. To print a reasoning summary as well, make two changes.

**Change 1: request the summary.** Many Claude models omit it by default. On Claude 4.7 and later models and Claude Mythos Preview, the default display setting is `"omitted"`. Add `display: "summarized"` inside `thinking`.

**Change 2: loop over events.** Iterate over the stream object and branch on the delta type.

```python
client = anthropic.Anthropic()

with client.messages.stream(
    model="claude-opus-5-6",
    max_tokens=20000,
    thinking={"type": "adaptive", "display": "summarized"},
    messages=[{"role": "user", "content": "Design a rota for six shifts and four staff."}],
) as stream:
    for event in stream:
        if event.type == "content_block_delta":
            delta = event.delta
            match delta.type:
                case "thinking_delta":
                    print(delta.thinking, end="", flush=True)
                case "text_delta":
                    print(delta.text, end="", flush=True)
```

After the upgrade, some runs may still print only an answer. With `"type": "adaptive"`, Claude determines whether to think, so a response to this `claude-opus-5-6` request may have no thinking block. The loop handles that case without extra code, since the `thinking_delta` branch is simply never reached.